**One prompt, many inputs, a list of results**

To apply a single instruction to several texts concurrently, the Claude Cookbook's December 19, 2024 notebook "Basic workflows" needs two arguments: a prompt string and a list of input strings. Each input is appended to the prompt and sent through `llm_call`, a helper imported from the notebook's `util` module. The sample (non-production) Python function that does this is `parallel()`:

```python
from concurrent.futures import ThreadPoolExecutor

from util import llm_call

def parallel(prompt: str, inputs: list[str], n_workers: int = 3) -> list[str]:
    """Process multiple inputs concurrently with the same prompt."""
    with ThreadPoolExecutor(max_workers=n_workers) as executor:
        futures = [executor.submit(llm_call, f"{prompt}\nInput: {x}") for x in inputs]
        return [f.result() for f in futures]
```

In the stakeholder example, `stakeholders` is the input list and `impact_results` holds the returned list.